On a whiteboard, an administrator at a publishing house has sketched how staff should be grouped in Claude Enterprise: editorial, design, sales. She doesn't know whether the company directory can represent those groups.

This is the Structure & Identity decision, which covers organizations and groups. In a Claude Enterprise rollout it involves three parties. One is the Owner, in this case the administrator herself. Another is whoever runs the identity provider (IdP), such as Okta, Microsoft Entra ID or Google Workspace. The third is whoever knows what the directory can express, such as IT operations.

She should bring them two things: her proposed group structure and the directory groups that it relies on. Claude Academy offers this list of participants as a guide, not a rule, and one person may fill several of these parts.